"Beta Service" is the status of signing in with Claude, the Claude Platform feature through which a user signs in to an OAuth app with a Claude account. The label means that the feature is prerelease software. It is provided under the developer's agreement with Anthropic, such as the Commercial Terms of Service, and under the Service Specific Terms. While the beta lasts, its endpoints, parameters and behavior can change, and Anthropic cautions that it might not be suitable for production use.